Finding out which feature controllers the Zoom Windows Meeting SDK offers, and where each is declared, involves two locations, according to the partner-built Zoom plugin's architecture guide, which was written against v6.7.2.26830 of the SDK. The header for an individual feature sits in `SDK/x64/h/meeting_service_components/`. The full set of controllers can be read in one place, on lines 1103-1314 of `SDK/x64/h/meeting_service_interface.h`.